**What to delete and what to leave**

A car wash chain's maintenance assistant is giving up delayed pump diagnostics, and the error fix that the developer is following says to take the wait tool out of `tools`. A search for `wait` in stored conversations turns up dozens of hits, and it isn't obvious which ones matter.

When converting async calls to ordinary calls on the Claude Messages API and removing the wait tool, the hits fall into two groups. Every `tool_addition` or `tool_removal` block that refers to the wait tool must be deleted. Claude's earlier wait calls and their results can remain in `messages`.

The costs differ by edit. Rewriting results invalidates the prompt cache from the first edited message on, while removing the wait tool invalidates it from the start. If responses have thinking blocks, either kind of edit can also fail the prefix check.